A legal operations manager at a manufacturer was mapping which steps of the litigation workflow could be automated. She asked whether the tool that drafts brief sections could also submit the finished document to the court's docket once the text was ready.

It cannot. The brief-section-drafter skill in Anthropic's claude-for-legal litigation-legal plugin lists what it does not do, and the last item is: "File anything. Ever." Claude uses the skill to draft a section of a brief in house style and to flag facts and citations that need checking, and its work stops there. The drafting notes it attaches warn that filing carries Rule 11 / Rule 3.3 exposure and that a licensed attorney reviews, edits and takes professional responsibility before the section goes on the docket. In her map, filing stays a human step.